Facing twenty example projects, a junior developer named Luis cannot tell which one to open first. His eventual goal is to pull sound out of live sessions. The Zoom plugin's Video SDK Windows samples reference recommends starting with `VSDK_SkeletonDemo` to understand the basic flow. That sample is the minimal code for joining a session, and it demonstrates SDK initialization, JWT authentication, session join and leave, the Windows message loop and a basic delegate implementation. After that, the reference advises moving to `VSDK_getRawVideo` or `VSDK_getRawAudio` depending on one's needs. The first captures raw YUV420 video frames and the second captures raw PCM audio. Since Luis needs audio, he studies `VSDK_SkeletonDemo` and then continues with `VSDK_getRawAudio`.